On a fresh laptop, an engineer improving a travel-booking chatbot wants to turn his `/claude-api hillclimb` results into a browsable page. He finds only one of the two scripts a teammate mentioned and is unsure which to run, or with what.

The eval hill-climbing workflow in the claude-api skill, which iterates on a Claude-powered app against a fixed eval, has a simple selection rule. If `shared/evals/report/build-report.mjs` is on disk, that is the builder to use; it is called the full viewer. Otherwise, the fallback is `shared/evals/report/build-report-lite.mjs`, the lite builder. Both paths are relative to the claude-api skill's base directory, so he should resolve them from there. Either script runs with `node` or `bun`, and it is pointed at the flow directory, `.claude/hillclimb/<flow>/`.